Review season has started, and Priya, who manages a customer support team, spends her afternoons in Claude drafting documents. Each time a review or a check-in comes up, she has to switch over to Windmill, the platform her company uses for people processes, and she would rather stay where she is working.

Windmill HR, a listing in the Claude marketplace at claude.com/marketplace/plugins/windmill-hr, is meant for this. Its description reads: "Draft performance reviews, manage 1:1s, send pulses, and collect feedback in Windmill, without ever leaving Claude." A 1:1 is a one-on-one meeting, and a pulse is a pulse survey. Priya opens the listing page, selects "Add to Claude," and can then handle those four kinds of Windmill work from inside her Claude conversation.